Olu's MCP server renders 3D scenes in the background, and he marks every mishap with one catch-all label, whether the job runner broke or the server lost track of a render entirely.

SEP-1686 (Tasks, created 2025-10-20) separates those cases. The proposal is a historical record of the experimental tasks feature in the `2025-11-25` Model Context Protocol specification. The status `failed` means that the task lifecycle itself encountered an error, unrelated to the logic of the associated request. The status `unknown` is a terminal fallback for unexpected error conditions in which the receiver (the party handling the request, here Olu's server) cannot determine the task's actual state. Both are terminal, so a task cannot leave either one. Olu SHOULD use `failed` with an error message when possible and keep `unknown` for renders whose state he cannot establish. The draft specification moves tasks to the `io.modelcontextprotocol/tasks` extension (SEP-2663).